A developer adapting a store assistant for holiday cottages realizes that her listings have no ordinary price: they have a rate per night. She needs the cap on price changes to cover that field too. The merchant agent in anthropics/commerce-agents uses three tuples of field names to control what a proposed, or staged, change may touch. Fields in `protected_fields` can never be staged. Fields in `price_bearing_fields` are the ones that the price cap reads. Fields in `listing_update_blocked_fields` may not be part of a free-form listing update.

A domain that prices under another name, such as a nightly rate, a monthly fee or a tier price, appends to these tuples and never replaces them. She therefore adds her nightly rate field to the existing entries, including `price_bearing_fields` so that the cap reads it, and leaves the original names in place.